Kenji teaches piano from home and would like help reading his bank activity, but he is unwilling to type his banking password into a chat. He also wants a way out if he changes his mind next month.

Personal Finance in Claude, the beta feature that answers questions from connected bank and card accounts, addresses both concerns. To connect an account, Kenji signs in to his bank himself. Anthropic says that Claude doesn't ask for or see the bank password. The connection is also reversible: a user can unlink an account at any time, so Kenji can try the feature with one account and remove that account later. While an account is linked, access is read-only, which means Personal Finance can't move, manage, or invest his money.